**The meal planning prompt test**

The meal planning prompt in the Claude Academy course Building with the Claude API served as a test of how much specificity matters. Adding output guidelines, meaning a list of what the response should contain, raised the prompt's evaluation score from 3.92 to 7.86. The score more than doubled, and the change behind it was simply telling Claude exactly which elements to include, such as daily calories and portion sizes in grams.